Every time Claude Code delegates part of a job, a security engineer named Dario types a reminder asking Claude to pass his team's guidelines along to the helper. He forgets about half the time and wants the reminder delivered automatically.

A `SubagentStart` hook does this. It runs when Claude spawns a subagent with the Agent tool, and it can return `additionalContext`, a string that Claude Code adds to the subagent's context at the start of its conversation, before its first prompt. Dario's hook returns this JSON:

```json
{
  "hookSpecificOutput": {
    "hookEventName": "SubagentStart",
    "additionalContext": "Follow security guidelines for this task"
  }
}
```

The hook has a firm limit: it can't block the creation of a subagent, so it informs the helper without being able to stop the launch. For the built-in `web-fetch` subagent, Claude Code runs `SubagentStart` hooks from managed settings only.